Sofia runs a training program at a retail chain and follows a handful of pilot participants. She currently downloads Claude activity for the entire company and deletes every row she doesn't need.

Narrowing can happen in the request. The Claude API's List User Activity endpoint (`GET /v1/organizations/analytics/users`, beta organization analytics) takes `filter[]` entries written as `dimension:value`. It supports three dimensions: `project_id`, `rbac_group_id` and `user_id`. Repeating the parameter within one dimension means OR, while combining different dimensions means AND. This request returns either of two users, provided they held the given group:

```http
GET /v1/organizations/analytics/users?date=2026-02-10&filter[]=user_id:{id1}&filter[]=user_id:{id2}&filter[]=rbac_group_id:{id}
```

Up to 100 entries are allowed, and any unsupported dimension returns 400. A `project_id` filter cannot be combined with `rbac_group_id`. Sofia's organization needs a Claude Enterprise plan and a `read:analytics` key.